**When a budgeted session hits its spend cap**

A Claude Managed Agents session that runs with a budget pauses when its list cost reaches the cap, and nothing it has done so far is lost. Something then has to choose, session by session, between raising the budget to let the work continue and leaving it paused, perhaps paging an operator. A supervisor process gets one notification for this, with the session id included so it can look up, decide and act. The webhook to register for it is `session.budget_reached`.